A monthly recap in Claude summarizes your topics and activity over a range of months, on Free, Pro, Max, and Ultra plans. A new recap can replace the one that covered the same months. Once that happens, the app hides the older version, and your Claude data export doesn't include it. This differs from recaps of earlier months that simply aren't displayed on the Reflect page, since those saved recaps are exported.